# Questions and answers about Context7

**Which tools come with Context7?**
There are two. Under the heading "Tools," the Context7 listing in the Claude marketplace shows `resolve-library-id` and `query-docs`.

**What problem is Context7 meant to address?**
According to its listing, Context7 does away with three things: switching between tabs, hallucinated APIs, and the generation of outdated code. "Hallucinated APIs" are, in the listing's phrasing, APIs "that don't exist," meaning interfaces that a language model writes into code as though they were real. All three benefits are claims made by the listing.

**How does it go about this?**
The listing gives the mechanism in one sentence: "Context7 fetches up-to-date code examples and documentation right into your LLM's context." LLM stands for large language model, and the context is the text that the model works from when it responds. Two kinds of material are retrieved, namely documentation and code examples.

**Who or what is the documentation for?**
The tagline names the intended recipients: "Up-to-date docs for LLMs and AI code editors."

**Where can someone find Context7 and add it to Claude?**
Its page in the Claude marketplace is claude.com/marketplace/plugins/context7-connector. That page carries an "Add to Claude" link, and the link opens in a new tab.